A furniture retailer's shopping assistant begins every request with the same long product guide. The bill and the response times bother the developer, who also plans to strip stale inventory lookups from long chats.

Two Claude Platform features are involved. Prompt caching addresses the repeated opening: it lowers cost and latency by caching prompt prefixes. Context editing addresses the stale lookups: its tool result clearing strategy, `clear_tool_uses_20250919`, removes old tool results from the history before the prompt reaches Claude. Context editing is in beta, requires the `context-management-2025-06-27` header, and is used on `/v1/messages` with `context_management`.

These features are not independent, because context editing interacts with the prompt cache. The developer should plan them together and read the prompt caching guide, which covers that interaction, before turning both on in the assistant.